AgentCore Gateway (full name Amazon Bedrock AgentCore Gateway) is where agents get their MCP tools in the Claude Managed Agents beta on Amazon Bedrock. Among those tools is AWS's Web Search Tool. Access depends on two controls: the IAM role of the session, and the authorization that the gateway itself applies.